The `anthropic` gem, which is the Anthropic Ruby SDK for the Claude API, follows SemVer (semantic versioning) conventions for its releases. It states one rule about what counts as breaking: improvements to the `*.rbi` and `*.rbs` type definitions are considered non-breaking changes. Those files hold the SDK's RBI and RBS types and are non-runtime, meaning they describe types rather than run with the application.